**Virtual mounts for `skill://` namespaces**

A virtual mount is the alternative to a separate `read_resource` tool that SEP-2640 (Model Context Protocol Skills Extension, created 2026-04-23) offers host applications in its implementation guidelines. The host maps each server's `skill://` namespace onto a virtual path, using one mount root per server so that the path encodes server identity, and translates file reads beneath it into `resources/read` calls. Reads are resolved on access. The mount MUST NOT be populated by fetching the skill's files in advance.